# Troubleshooting: file surprises in the Claude Code sandbox after 2.1.326

The sandbox restricts what Claude Code's shell commands can do, including where they write. Each symptom below traces to a change in version 2.1.326 (November 16, 2026).

**A command can't write to a folder in my home directory.**
On macOS, Linux and WSL, sandboxed commands stopped writing to some sensitive home folders by default. Try listing the folder in `sandbox.filesystem.allowWrite` in user or managed settings. Only some of these folders can be allowed this way.

**`/rewind` says files were skipped.**
With the sandbox on, `/rewind` on macOS, Linux and WSL was changed to leave some files untouched and to report them as skipped. Check the reported files, because they still hold their current contents.

**A command that creates a folder fails, skips, or puts its output one level too deep.**
See whether the folder was passed with `--add-dir`. On Linux and WSL, the Bash sandbox began creating some missing `--add-dir` folders before each sandboxed command, so the folder can already exist when your command runs.

**Every edit in the session's mods folder asks for approval.**
Edits there were changed to ask more often, and sandboxed commands to write to fewer folders. When all edits ask, look in that folder for a link to an unreadable path or a network path, and remove it.

**`sandbox.excludedCommands` has no effect.**
Check how Claude Code was started. `claude mcp serve` was changed to ignore that setting.